A newsroom's archive-search tool has a home-made recovery rule: whenever the agent's turn fails, it gives up and shows an error. Editors later find that the agent produced an answer anyway, after the tool had stopped listening.

The tool uses Claude Managed Agents (beta) with workflow runs, background executions of programs that coordinate many agents. A `session.status_idle` with stop reason `retries_exhausted` means the agent's turn failed on an error. If a run ended and the agent hasn't read its result yet, the server starts a new turn with no input from you, and the session goes `running` again.

So the tool should keep the event stream open after that idle. When the session returns to `running`, it waits for the next idle and judges completion there: all created runs ended, followed by `end_turn` that its own request didn't cause.